**Locating a webhook signing secret rotation**

Rotating the signing secret of a webhook endpoint on the Claude platform makes the old secret invalid at once. To find when that happened, filter the compliance activity feed for `platform_webhook_endpoint_secret_updated`. Creation of an endpoint, updates to its configuration and its deletion are logged as `platform_webhook_endpoint_created`, `platform_webhook_endpoint_updated` and `platform_webhook_endpoint_deleted`.

```
GET /v1/compliance/activities?activity_types[]=platform_webhook_endpoint_secret_updated
```